**Is Claude's thinking feature a beta? Which clouds have it, and what's its data retention status?**

Thinking, which lets Claude reason through a problem before answering, is stable, not beta. It has stable status on each of these platforms:

- Claude API
- Amazon Bedrock
- Amazon Bedrock (bedrock-runtime)
- Claude Platform on AWS
- Claude Models on Google Cloud (Anthropic managed)
- Claude Models on Google Cloud (Google managed)
- Microsoft Foundry

As for retention, thinking is eligible for zero data retention (ZDR). That eligibility has a qualification: restrictions apply to Covered Models, so it shouldn't be read as unconditional for every model that supports thinking.